The admin CLI, `cma-server-admin`, is what operators of self-hosted Claude Managed Agents use to create environments and the environment keys that go with them. An environment key is the credential held by workers that poll the server, and it authenticates one environment's work queue and sessions. The tool runs on Linux, on both x86-64 and Arm, and on macOS with Apple silicon.